CargoAi, in the words of its Claude marketplace listing, is "an AI-powered freight agent". The listing says the agent helps freight forwarders get instant quotes and monitor shipments faster, with less friction. It also states that CargoAi brings a user's CargoMart operations into the conversation with Claude and invites users to make CargoAi a native part of their AI workflow.